# Tuning Guide: Picking Thresholds With the Token Counter

Two numbers govern when tool result clearing (`clear_tool_uses_20250919`) acts: `trigger` and `clear_at_least`. The strategy belongs to context editing, a beta feature of the Claude API that uses the `context-management-2025-06-27` header. Because the token counting endpoint accepts context management settings, candidate values can be tried against a saved conversation to preview the prompt size after editing.

**Set the starting line.** `trigger` is the threshold that the prompt must exceed before clearing starts. It is given in `input_tokens` or `tool_uses` and defaults to 100,000 input tokens. A 70,000-token conversation stays under the default but is well past a trigger of 30,000.

**Measure.** With the Python SDK and Claude Opus 5.6, where `history` is the saved message list:

```python
preview = client.beta.messages.count_tokens(
    model="claude-opus-5-6",
    messages=history,
    betas=["context-management-2025-06-27"],
    context_management={
        "edits": [
            {
                "type": "clear_tool_uses_20250919",
                "trigger": {"type": "input_tokens", "value": 30000},
                "keep": {"type": "tool_uses", "value": 5},
            }
        ]
    },
)
saved = preview.context_management.original_input_tokens - preview.input_tokens
```

`original_input_tokens` is the size before any clearing, and `input_tokens` is the final size after context editing. Values of 70,000 and 25,000 give savings of 45,000 tokens.

**Set the floor.** Clearing tool results invalidates cached prompt prefixes and brings cache write costs, so a small saving may not justify it. `clear_at_least` states the minimum number of tokens that each activation must remove, for example `{"type": "input_tokens", "value": 5000}`. It has no default value. When the API can't reach the minimum, the strategy isn't applied at all. A floor placed above what the conversation can yield therefore prevents clearing even after the trigger has been exceeded, and the measured savings show what range is attainable.